**Strange result: Claude says my uploaded document contains nothing but a filename. I called `$client->files->upload(file: 'upload_me.txt')` in PHP. What went wrong?**

The upload did what that call asks for. The Anthropic PHP SDK treats a plain string passed to `file:` as the contents of the file and never opens it as a path. Your Files API file therefore holds the text `upload_me.txt` and none of the data in the file on disk. To send the real file, open it and wrap the handle with `FileParam::fromResource()`:

```php
use Anthropic\Core\FileParam;

$file = $client->files->upload(
    file: FileParam::fromResource(fopen('upload_me.txt', 'r'), contentType: 'text/plain'),
);
```

Keep the wrapper, because a bare `fopen()` handle raises a `TypeError`. Calling `$client->files` without a beta header works on SDK 0.43.0 or later.